**Comparison: Three Zoom Virtual Agent Breaks and Where Each Is Fixed**

The Zoom plugin in Anthropic's knowledge-work-plugins repository includes a troubleshooting guide for Zoom Virtual Agent. Three of its entries are repaired in three separate places: product preferences, the script tag, and link-handling code.

| Problem | What the guide reports | What to change or verify |
|---|---|---|
| Subdomain/login failure | Login fails due to a subdomain connection issue | Subdomain allowlist and environment settings in Virtual Agent preferences |
| Script tag loads inconsistently | `defer` can break execution order in certain third-party-link flows | Remove `defer` or use `async`, based on page lifecycle |
| Deprecated URL command usage | The legacy `openURL` command path behaves unpredictably across versions | DOM links (`target="_blank"`) or `window.open`, and explicit native navigation handlers |

The login failure is the only one of the three whose fix is a verification of settings. The developer opens Virtual Agent preferences and checks both the allowlist of subdomains and the environment settings.

For the script tag, the guide leaves a decision to the developer. Dropping the `defer` attribute and switching to the `async` attribute are both offered, and the page's lifecycle determines which one fits. The guide attributes the fault to certain third-party-link flows and does not say that `defer` fails everywhere.

The `openURL` entry calls for replacing an old mechanism. Either a DOM link with `target="_blank"` or `window.open` takes over from the legacy command, and the guide pairs that choice with explicit handlers for native navigation.